**`reply_mode` on a workspace object**

`reply_mode`, which sets how Claude takes part in a Slack channel, reads as `null` in every workspace's JSON from the Claude Tag API. A workspace reacts to the field in two ways:

| Sent to a workspace | Result |
| --- | --- |
| `null` | No change |
| Any other value | `400` |

Only channels store the setting. The API is a beta feature for Claude Enterprise organizations.